Diego works on operations software for a marketing agency and maintains servers for Slack, GitHub and Asana. His first draft calls the actions `send_message`, `create_issue` and `list_tasks`, and he worries that such plain names could collide with names from another server.

Anthropic's mcp-builder skill addresses this in its Node/TypeScript MCP server guide for v1 of the SDK. Tool names should be in snake_case, meaning lowercase words joined by underscores, and should be clear and action-oriented, as in `search_users`, `create_project` and `get_channel_info`. To prevent overlaps, the guide says to include the service context in the name. Its three examples match Diego's case: `slack_send_message` instead of `send_message`, `github_create_issue` instead of `create_issue`, and `asana_list_tasks` instead of `list_tasks`. The chosen name is the first argument that Diego passes to `server.registerTool()`.